Eight steps make up a comprehensive review of an Anthropic Cookbook notebook. Claude begins by reading the style guide and finding the notebook, and it asks the user for a path when one is missing. Automated checks come next, followed by a look at the markdown they produce and a manual read against the rubric and style guide. Each dimension is then scored, the report is written, and concrete improvements are shown with line references based on the style guide templates. This sequence is the workflow of the cookbook-audit skill in anthropics/claude-cookbooks.